**Q: "Server is temporarily limiting requests" has the word server in it, so that's a Claude Code server error, right?**

No. Despite the wording, Claude Code's error reference files `Server is temporarily limiting requests` under usage limits. The same category holds:

- `You've hit your session limit`, `You've hit your weekly limit`, `You've hit your Opus limit` and `You've hit your Sonnet limit`
- `Usage credits required for 1M context`
- `Request rejected (429)`
- `Credit balance is too low`
- Spend-limit messages such as `You've hit your monthly spend limit` and `This request exceeds your group's budget`

When any of these appears, go to the usage limits guidance at code.claude.com/docs/en/errors, not the server errors guidance.